**Finding where each setting lives in Claude Managed Agents**

Choosing the model, system prompt, tools, MCP servers, and skills means defining an Agent. Deciding which packages and what network access the container template has means configuring an Environment. When one agent instance runs inside that environment to do a specific task and produce outputs, that is a Session. The user turns, tool results, and status updates passing between the application and the agent are Events. These four names are the core concepts of Claude Managed Agents, Anthropic's hosted agent runtime.